**Q: What due diligence did Cresta do on the Claude Agent SDK for Conductor?**

A: Cresta's team evaluated the Claude Agent SDK against the work that Conductor, its agent builder, needed to perform. That work involved tasks with multiple steps, substantial context, and repeated tool use. The team's review also covered five areas across the implementation: data privacy, tenant architecture, organization-level key distribution, controls, and observability. The SDK now sits beneath Conductor as a general-purpose execution harness that gathers context, calls tools, and writes and runs code.